**Creating a Message Batch on Claude Platform on AWS: is the workspace in the URL, the body, or somewhere else?**

It goes in a request header. The Claude Platform on AWS example for `POST /v1/messages/batches` identifies the workspace with this curl option:

```bash
-H "anthropic-workspace-id: $ANTHROPIC_AWS_WORKSPACE_ID"
```

The header name is `anthropic-workspace-id`, and the value comes from a shell variable holding the workspace ID. Neither the URL, `https://aws-external-anthropic.$AWS_REGION.api.aws/v1/messages/batches`, nor the JSON body mentions the workspace. If you've seen a workspace ID inside a path, that was probably the Google Cloud (Anthropic managed) endpoint, which places it after `/workspaces/` in the URL.